**What comes back from a funder search with Candid?**

*If I ask Claude for California funders of youth education, what do I get? Just names?*

More than names. With the Candid connector enabled, a prompt like "Find foundations in California that fund youth education programs" leads Claude to search Candid's data with a location filter and a subject filter. The matching foundations come back with three kinds of detail:

- links to their Candid profiles
- their mission focus
- transparency seal details, where the seal level runs from Bronze (basic core information) to Platinum (the most comprehensive)

The Candid connector is in beta and is available on all paid Claude plans, where basic search is free.